Status-request emails to outside counsel can exist in two forms in the litigation-legal plugin from Anthropic's claude-for-legal repository. For a lasting record, there are the markdown files kept in `oc-status/`. For acting on the requests, there are drafts placed in the user's Gmail inbox, described as "the action layer." The inbox drafts appear on one condition: `/litigation-legal:oc-status` creates them, in addition to the markdown files, when the Gmail MCP is authenticated.